After adding a backup model to her Claude Fable 5.2 calls, the developer of a stunt-choreography planner deleted the "sorry, we couldn't answer that" screen, reasoning that someone would always reply. A tester soon hit a turn with nothing to show.

Refusal fallbacks on the Claude API (beta: header `anthropic-beta: server-side-fallback-2026-07-01`, body field `"fallbacks": [{"model": "claude-opus-4-8"}]`) re-run a declined request on another model in the same call. They do not guarantee an answer, since the fallback model can itself refuse. When the final response carries `stop_reason: "refusal"`, every model in the chain declined.

The screen has to come back, driven by that field. With the curl output saved in `$response`:

```bash
if [ "$(echo "$response" | jq -r '.stop_reason')" = "refusal" ]; then
  echo "whole chain refused"
fi
```